Oksana has just written the token-endpoint code that accepts signed identity tokens for her analytics product's MCP server. She has no Claude organization to test with yet, so she has been hand-crafting JWTs in a script.

Okta's Cross App Access sandbox at https://xaa.dev suits this stage. While developing support for Enterprise Managed Auth, the Claude feature that exchanges a signed JWT called an identity assertion for an access token, she can point the sandbox at her authorization server. It tests the JWT bearer grant and metadata discovery, and it needs no Claude organization.

The sandbox is the development step, and an end-to-end test comes after it. For that, Oksana needs a Claude organization on a Team or Enterprise plan, where she signs in as an Owner or Primary Owner.